The finance manager of a youth sports league has approved a fixed number of Claude seats and wants to be sure that adding coaches and office staff never pushes the league past it.

On Claude Team and Enterprise plans, inviting by email is the method that stays inside the purchased count. An admin sends the invitations under Organization settings > Members, and each pending invitation uses one of the purchased seats, even before the person accepts.

The other routes behave differently when seats run out. With an invite link, or with organization discovery (staff on the organization's email domain are prompted to join when they sign up), each new joiner can add a paid seat automatically once the purchased seats are used. The league's admin therefore adds people by email address rather than circulating a link.